Anthropic can diagnose a real quality regression in Claude Code fastest when it has the conversation transcript. Once model selection, effort level, context pressure and stale instructions have been checked and answers still seem wrong, send a report comparing the expected result with the actual one. The command that submits that description together with the transcript is `/feedback`.